A team porting a Claude API agent between languages needs the right method for having the SDK run the tool loop. Go code uses `client.Beta.Messages.NewToolRunner()`, the only form with a `New` prefix, while C# uses `client.Beta.Messages.ToolRunner()`. Java chains method calls in `client.beta().messages().toolRunner()`, and PHP uses arrows in `$client->beta->messages->toolRunner()`. TypeScript has camel case in `client.beta.messages.toolRunner()`, and Python has snake case in `client.beta.messages.tool_runner()`. All six go through the client's beta namespace and start the same feature, the tool runner.